The model ID is the part of an AWS Bedrock (Amazon Bedrock) request that selects which model does the work. An application's server includes it alongside the user message when its Bedrock client makes the request. The model it identifies, for example Claude Haiku or Claude Sonnet, is the one that processes the request and generates the text.